**`trigger.category` on the `fallback` block**

`trigger.category` lives on the `fallback` block of a response from server-side fallback, a beta feature of the Claude API that retries refused requests on another model. The block comes after a declined attempt, and the field holds that attempt's category. Its value has a cost consequence in one case: an attempt that declined before producing any output is billed only in the billed categories. An attempt that declined partway through its output is billed regardless of the category.